**Q: If spec generation is automated in the AI-native SDLC playbook, does Claude also decide when a spec is ready and start the build?**

It does not. Claude Academy's AI-native SDLC playbook always leaves that decision to a human teammate. The product owner decides whether `spec.md` (the requirements and design spec Claude wrote) and `intent.md` (the record of what was asked for) progress to build. For anything the organization classes as higher risk, the product owner consults a technical lead.

Accepting the spec is the event that starts the next step, the plan mode play in Stage 3: Build. Even when an automated job has written `spec.md` and opened it as a pull request, the build starts only after that human acceptance.